User scope is the install option that the Claude for Legal QUICKSTART.md recommends when `/plugin install` asks whether a plugin is for the current project only or for all projects. Project scope blocks the plugin from reading files outside the project folder, and most skills need to read the user's files. According to the guide, user scope grants no extra file access: the plugin can only read files that the user explicitly points it at or that are in the current directory. The difference is that it works from any folder instead of one.